**Before approving a plugin, I'd like to know whether it can touch people's laptops or outside systems. Does Claude Enterprise classify plugins that way?**

It does, through a field called `reach`. The Plugins API, which is available to Claude Enterprise organizations only, reports `reach` for each plugin version. One word sums up how far that version extends on members' machines and beyond:

- `remote`: it declares an MCP server, a CLI, or something that counts as one.
- `privileged`: it isn't `remote`, but it meets a condition such as declaring a hook or an LSP (Language Server Protocol) server, or the server couldn't rule one out.
- `contained`: neither of the above applies.

Write your code to expect `null` as well. A `null` version is unclassified, which is different from `contained`.